**A mid-conversation 400 error after an MCP server changes its tools**

A conversation that uses the Messages API's Model Context Protocol (MCP) connector, in beta, can run normally and then receive a 400 error on a later request. One possible cause is that the MCP server changed its tools between requests, so the later request failed the prefix check on thinking blocks. This risk applies when the tool list is unpinned. The feature that holds the list steady is tool list pinning, enabled by `mcp-client-2026-11-21` or `mcp-client-2026-09-15`.